Warehouse pickers speak into a handheld scanner and ask things like which aisle holds a given pallet. The developer behind the assistant, built on Claude Sonnet 5.5, wants it to go straight to the inventory lookup with no reasoning first, and she never asked for reasoning in her requests.

She gets it because adaptive thinking is on by default for Claude Sonnet 5.5. In this mode the model decides how much to think, steered by the effort parameter. To turn off up-front thinking, the request sends the lowest thinking setting:

```
thinking: {type: "between_tools"}
```

This setting must be paired with `high` effort or below, and `high` is already this model's default on the Claude API. The `"disabled"` type looks like the natural choice, but Claude Sonnet 5.5 rejects it with a 400 error.